An operations manager at a small design agency is choosing add-ons for the staff who work with Claude. Before he recommends the one that links Claude to the agency's issue tracker, he asks whether anyone has checked who the developer is.

The listing for Backlog MCP Server in the Claude marketplace answers this in its "Developer tier" field, which reads "Verified". The marketplace explains the term this way: "Verified plugins come from developers whose identity Anthropic has verified." So the label on Backlog MCP Server, the plugin that connects Claude to Nulab's Backlog, tells the manager that Anthropic has verified the identity of the plugin's developer. The definition concerns who the developer is, and that is the question he asked.